New hire Amara reads that Claude Code on Enterprise normally starts on Opus 5.6. She runs `/model default` and ends up on something else, and she wants to know what decided that.

The `default` alias doesn't always mean the account-type default. When an admin on a Claude Enterprise plan has set an organization default model, `default` resolves to that model instead. This requires Claude Code v2.1.196 or later, and the organization default must first pass restriction checks. The Default row in the `/model` picker then shows the model's name with the label Org default.

Three other things can also decide it. The alias can resolve to the model set with `ANTHROPIC_DEFAULT_MODEL` under certain conditions, or to the model recorded on the account. When managed settings enforce the allowlist, it can resolve to another model in `availableModels`. Amara can start by opening `/model` and checking for that label.